Where does the OIDC (OpenID Connect) discovery URL come from when you federate Idira Secure Workload Access (SWA) to the Claude API? It is among the trust domain's settings, and reading them takes an authenticated request with two headers:

```bash
curl -sS "https://acme.secretsmgr.cyberark.cloud/api/swa/trust-domains/prod.example.com" \
  -H "Authorization: Token token=\"$TOKEN\"" \
  -H "Accept: application/x.secretsmgr.v2+json"
```

Here `acme` stands for the tenant subdomain and `prod.example.com` for the trust domain. `TOKEN` holds a Secrets Manager access token, since the request goes to the Secrets Manager API.